A wedding-photography studio has agents that draft client emails and one agent that checks venue details online. Its gateway to the model refuses any request that includes tools for reaching the internet, and model calls have been failing since the upgrade from 0.16.0.

In self-hosted Claude Managed Agents, upgraded from 0.16.0 or earlier, the remedy for an `anthropic-messages` model gateway that rejects web tools is to delete every `web_tools` setting.

Deleting them affects agents in two different ways. An agent that names a web tool and leaves that tool on is refused by the server, so the problem is visible. Any other agent simply loses the web tools, and no error reports the loss. The studio's developer therefore reviews all agent definitions, because an agent that relied on web tools without naming one gives no warning.